The bootstrap response is the JSON configuration that Claude Desktop receives from an organization's bootstrap server, a self-hosted HTTPS endpoint. The app holds the full response in memory and doesn't save it for the next launch, although files that the app writes for crash reporting can hold values from it. If the server becomes unreachable while Claude Desktop is running, the app keeps using the in-memory response and retries. Active users aren't disrupted by the outage until they relaunch.